**Which request parameter turns on a committed-use discount in the Claude API?**

There isn't one. Committed-use discounts are commercial pricing, meaning pricing that isn't set by a Claude API request parameter, and workspace spend limits fall in the same category. Both are out of scope for the Claude Cookbook guide "Cost Optimization on the Claude API," so you won't find instructions for them there. That guide deals with levers you apply through your requests and your agent's architecture: prompt caching, input token management, agent-loop efficiency, output token management, the Batch API, and model selection and effort. For committed-use discounts or other commercial pricing, the guide directs customers with material steady-state spend to their Anthropic account team.